**Draft, Current and Final revisions of MCP**

*New to the Model Context Protocol. Spec revisions have labels on them. Is "Final" the one I should build against?*

"Final" doesn't mean newest or recommended. A Model Context Protocol (MCP) specification revision may carry one of three labels:

- **Draft**: the specification is in progress and not yet ready for consumption.
- **Current**: this is the present protocol version. It is ready for use and may continue to receive backwards compatible changes.
- **Final**: the specification is a past, complete one that will not be changed.

The label that identifies today's ready-for-use version is Current, and the revision holding it is `2026-07-28`. A Final revision is frozen, and a Draft isn't ready to be consumed yet.